Jobs in a property-management tool keep getting marked complete with half the maintenance scheduling undone. The developer's script closes a job as soon as the agent goes quiet. The agent runs on Claude Managed Agents (beta header `managed-agents-2026-04-01`), and the logs show `requires_action` on the unfinished sessions.

That value means the agent is not finished. The session is waiting on the client for one of two things. It may need a paused tool call confirmed, which the client answers with a `user.tool_confirmation` event whose `result` is `allow` or `deny`. It may instead need the output of a custom tool, one that the client runs itself, returned in a `user.custom_tool_result` event. Both replies are POSTed in an `events` array to `https://api.anthropic.com/v1/sessions/$SESSION_ID/events`. The script should keep the job open on `requires_action` and send whichever reply the session is waiting for.